**Worked example: one session's afternoon on the `cma-sandboxes` chart**

A developer runs Claude Managed Agents (beta) with self-hosted sandboxes, using Anthropic's `cma-sandboxes` Helm chart with default settings. The chart's dispatcher assigns every session a Kubernetes pod. Here is what happens to a session that analyzes log files.

**The first message arrives.** The session gets a pod, which runs the `ant` CLI worker under gVisor, behind the chart's network policies. The pod has a filesystem and resource limits separate from those of other sessions. It doesn't hold the environment key, since only the dispatcher does. The agent writes its notes to `/workspace`.

**A follow-up arrives ten minutes later.** Session affinity applies: every message in a session is sent to that session's sandbox, so the same pod handles it.

**The developer leaves for an hour.** After 30 idle minutes, the default value of `sandbox.idleTimeout`, the pod stops. The `/workspace` volume is kept, because it lasts until the session ends.

**The developer returns and sends another message.** A pod starts on the same volume, and the notes are still in `/workspace`.

**The developer considers extending the agent.** A memory store is possible, as these pods support memory stores with the default sync settings. A custom tool is not, because the chart's sandbox pods don't support custom tools.

**The session ends.** The volume's lifetime is over, but the transcript follows a different rule. Sessions are stateful resources, and transcripts persist until the developer deletes them. Managed Agents isn't eligible for zero data retention (ZDR), apart from self-hosted Managed Agents under Legacy ZDR.